Rafael keeps one conversation locked down for his production configuration and lets another run freely on a prototype. He'd like the prototype conversation to pass along a request, but he fears that it would carry its looser rules with it, or read as though he had typed it himself.

The Code tab of Claude Desktop addresses both worries when Claude sends a message from one session to another. Claude Code quotes each incoming message and attributes it to the session that sent it, so the request is marked as coming from the prototype session. When Claude acts on the message, it still follows the receiving session's own permission settings.

Rafael can say "tell the config session the port changed" in the prototype session, and whatever Claude does in response is governed by the configuration session's permissions.